**One turn, moment by moment: a Claude Managed Agents session seen from a TypeScript client**

This timeline follows a single request, "Review the auth module", through the SDK's `client.beta` calls.

**Moment 1: the stream opens.** The client awaits `client.beta.sessions.events.stream(session.id)` before doing anything else. A stream carries only what happens after it opens, so opening it late loses the earliest events.

**Moment 2: the message goes out.** With the stream live, the client sends the request.

```typescript
await client.beta.sessions.events.send(session.id, {
  events: [{ type: "user.message", content: [{ type: "text", text: "Review the auth module" }] }],
});
```

**Moment 3: events arrive.** The handler switches on `event.type`. For `agent.message` it prints `block.text` from each `text` block in `event.content`. Tool activity appears as `agent.tool_use`, `agent.mcp_tool_use` or `agent.custom_tool_use`; the custom variant supplies `event.name`, `event.input` and an `evaluated_permission` that decides whether the tool is run. Status arrives as `session.status_idle` or `session.status_terminated`.

**Moment 4: a call pauses.** An `agent.tool_use` event has `evaluated_permission: "ask"`. That value appears under the `always_ask` permission policy, or under `auto` when no determination was reached. The call does not proceed until the client decides. If an idle event with `stop_reason.type` of `requires_action` comes in, the session is waiting on the client, and the loop has to keep reading.

**Moment 5: the client answers.**

```typescript
await client.beta.sessions.events.send(session.id, {
  events: [
    {
      type: "user.tool_confirmation",
      tool_use_id: event.id,
      result: (await approve(event)) ? "allow" : "deny",
    },
  ],
});
```

`tool_use_id` is the ID of the tool-use event that paused. The developer supplies `approve()`, which asks a person or applies a rule. On an unattended run it denies, and it must never allow every paused call.

**Moment 6: the turn ends.** An idle event with a different stop reason arrives, and the loop exits.